Enabling the Compliance API is where setup begins; key creation comes after it. Turning it on starts activity recording for the organization. In Claude Enterprise organizations it has a second effect: transcript capture begins for local sessions, meaning sessions that run on users' machines.